**`input_transformations` in testing and in production**

`input_transformations` is what to log when migrating code that builds its own Messages API `messages` array to Claude Fable 5.2. For the test, run a session with this beta header and setting:

```text
anthropic-beta: thinking-binding-controls-2026-08-01
thinking.block_binding.prefix_mismatch_behavior: "drop_block"
```

Fix every `prefix_binding_mismatch` entry that appears. Such entries come from the prefix check, which fails when `system`, `tools` or earlier messages change and thinking blocks are then sent back. The work continues after launch: monitor either the 400 errors or the `input_transformations` entries in production.